**`revoked_connection_ids`**

`revoked_connection_ids` is the field in the response from `https://auth.claude.com/v1/oauth/revoke` that lists the connections the request ended. It belongs to Linked billing in Claude Platform OAuth (beta). An empty list means the request found nothing to end, usually because the connection had already ended or the ID was unknown. For that reason, a request that sends `connection_id` can safely be repeated. Confirm the outcome by checking whether the customer is linked. In Python, with `response` holding the result of the `httpx2.post` revocation call:

```python
print(response.json()["revoked_connection_ids"])
```